`/claude-api prompt-audit`, the Claude Code command that removes prompting anti-patterns, raised accuracy by around 2 percentage points in Anthropic's customer support test on Opus 5.5. Anthropic gave three reasons. A retired thinking setting had made the API reject every routing request outright. A pair of contradictory refund rules had led Opus 5.5 to withhold four refunds it owed while it asked the customer to confirm. And a manual scratchpad had collided with Opus 5.5's built-in thinking, so that on three tickets the model wrote the tool call inside its reasoning and never executed it.